# Worked example: what role does Jane Doe hold, and since when is she a member?

A teammate asks two questions about Jane Doe, whose address is `user@example.com`. Both answers come from List Users, the Claude API endpoint at `GET /v1/organizations/users` that lists an organization's members.

Reading the whole membership is unnecessary, because the optional `email` query parameter filters by address. It expects a string in email format. The request authenticates with the API key as a Bearer token and also sends the optional `anthropic-version` header:

```bash
curl -G https://api.anthropic.com/v1/organizations/users \
    --data-urlencode 'email=user@example.com' \
    -H 'anthropic-version: 2026-10-21' \
    -H "Authorization: Bearer $ANTHROPIC_API_KEY"
```

Suppose the `data` array of the response contains this `OrganizationUser` object, the record for one member:

```json
{
  "id": "user_01WxYzAbCdEfGhJkMnPqRsTu",
  "added_at": "2024-10-30T23:58:27.427722Z",
  "email": "user@example.com",
  "name": "Jane Doe",
  "role": "admin",
  "type": "user"
}
```

The `role` field answers the first question: Jane is an `admin`. That is one of nine possible `OrganizationRole` values, the others being `billing`, `claude_code_user`, `developer`, `managed`, `membership_admin`, `owner`, `primary_owner` and `user`.

The second answer is in `added_at`, an RFC 3339 datetime string marking the moment the user joined the organization. Jane joined on 2024-10-30 at 23:58:27.

Be careful not to mistake `type` for the role. It reads `"user"` for every object of this kind, whatever role the member has. The remaining fields, `id`, `email` and `name`, confirm that the record belongs to the right person.